**Q: What legal research is the litigation-legal legal-hold skill supposed to do before a hold goes out?**

The skill in anthropics/claude-for-legal tells Claude to research the applicable preservation rule first. That means identifying the jurisdiction and where the duty comes from: common law, a rule of civil procedure, a regulatory preservation obligation, or a contract. Claude is then to confirm three currently operative points: the trigger standard (when the duty attaches), the scope standard (what must be preserved), and the sanctions exposure (the forum's spoliation doctrine). It must cite primary sources and flag the forum it relies on, since federal and state law can differ materially. If uncertain, it is to say so and get outside-counsel sign-off before issuing.